Luis split a large billing change into three branches, each built on top of the one before and each with its own pull request. He wants all three reviewed together while still knowing which problem belongs to which branch. Branches arranged this way form a stack, and Claude Code can review a branch and the branches it is stacked on in one run:

```
/code-review --stack
```

The findings come back grouped by branch. If Luis adds `--comment`, each finding goes to its own branch's pull request:

```
/code-review --stack --comment
```

A finding about the bottom branch therefore appears on the bottom branch's pull request. This option shipped in Claude Code the week of December 14–18, 2026.